**Q: Which engine events does Claude Code's `sec-default` mod listen on?**

A wide set. A mod hooks the engine's events as functions, and `sec-default` covers `classic.*` and `settings.*`; prompt events such as `prompt.section`, `prompt.context`, `prompt.attachment`, `prompt.compose` and `prompt.submit`; and the tool events `tool.describe`, `tool.offer`, `tool.register`, `tool.list`, `tool.call`, `tool.run`, `tool.check` and `tool.judge`. It also hooks `agent.offer`, `agent.spawn`, `agent.report` and `agent.call`; `fs.write`, `fs.stat` and `fs.list`; `process.run` and `process.spawn`; `env.get` and `env.set`; the `vcs` events (`vcs.detect`, `vcs.diff`, `vcs.isolate`, `vcs.list`, `vcs.status`, `vcs.release`); and `wasm.compile`, `telemetry.log` and `plugin.register`. Others include `ui.log`, `state.get`, `skill.prompt` and several `session` events.